**Q: Why does each new deployment of the long-horizon coding agent demo need a hand-written ECR policy, and what's the permanent fix?**

The CDK stack in Anthropic's archived repository anthropics/riv2025-long-horizon-coding-agent-demo does not give the AgentCore execution role read permissions for ECR, the AWS container image registry. Every new deployment therefore requires a manual inline policy. LEARNINGS.md proposes fixing `infrastructure/lib/claude-code-stack.ts` by adding, within the `agentCoreRoleName` block and alongside the other generated policies, an `iam.Policy` named `AgentCoreECRPolicy` attached to `agentCoreRole`. It allows three ECR actions on all resources:

```typescript
// Within the agentCoreRoleName block:
new iam.Policy(this, 'AgentCoreECRPolicy', {
  statements: [new iam.PolicyStatement({
    effect: iam.Effect.ALLOW,
    actions: [
      'ecr:GetAuthorizationToken',
      'ecr:BatchGetImage',
      'ecr:GetDownloadUrlForLayer',
    ],
    resources: ['*'],
  })],
  roles: [agentCoreRole],
});
```